The MCP Registry Moderation Policy is not final and might change in the future. It describes what the official Model Context Protocol (MCP) Registry at `registry.modelcontextprotocol.io` removes, what it leaves in place, how removal works, and how to appeal. The maintainers say that they are still learning how best to run the registry, which is currently in preview, and give that as the reason for possible changes.